**Q: Does every submission to the Claude connectors directory need a test login for the reviewers?**

No, it depends on the type of listing. Community listings in the Claude connectors directory don't need a test account. Verified review is different because it includes a hands-on test of your connector. If your connector needs sign-in, a reviewer emails you to ask for test access.

When you're going for Verified review with a connector that requires sign-in, prepare before that email arrives. Have a test or sandbox account ready, not a real customer account, and fill it with sample data so the reviewer can exercise real functionality. Don't put the credentials in the developer portal.